**`client.Beta.Sessions.Events.StreamEvents` in the Anthropic Go SDK**

`client.Beta.Sessions.Events.StreamEvents` streams a session's events through GET /v1/sessions/{session_id}/events/stream. This beta method of the Anthropic Go SDK takes a context, the session ID and an `anthropic.BetaSessionEventStreamParams` value. Its signature has a single return value, `*ssestream.Stream[anthropic.BetaManagedAgentsStreamSessionEventsUnion]`, and it does not return an `error` as a second value.

```go
client.Beta.Sessions.Events.StreamEvents(ctx context.Context, sessionID string, params anthropic.BetaSessionEventStreamParams) *ssestream.Stream[anthropic.BetaManagedAgentsStreamSessionEventsUnion]
```